A developer at a school district is adapting an open set of teaching skills and asks where generated files must be saved so that teachers actually receive them.

The `k12-check-for-understanding` skill in Anthropic's anthropics/k12-teacher-skills repository tells Claude to write both of its HTML files, the student handout and the teacher guide, into `$OUTPUT_DIR`. The runtime delivers from that directory, and a file written only to `/tmp` never reaches the teacher. Claude first creates the directory:

```
mkdir -p "$OUTPUT_DIR"
```

It then writes to paths such as `"$OUTPUT_DIR"/cfu_equivalent-fractions_student.html` and the matching `_teacher.html`. After writing, Claude is to list the directory and confirm that both files are present and non-trivial.

When there is no `$OUTPUT_DIR`, the skill has Claude present both documents inline in its reply, clearly separated.